Noor is writing an access report for a video production company. For each Claude API key, her director wants two answers: whose identity the key uses, and where it applies.

The List API Keys endpoint of the Claude API, `GET /v1/organizations/api_keys`, returns objects that speak to both. In Anthropic's example response, a key whose `key_type` is `"user"` includes these two fields:

```json
"principal": {
  "type": "user_actor",
  "user_id": "user_01WxYzAbCdEfGhJkMnPqRsTu"
},
"scope": {
  "type": "workspace",
  "workspace_id": "wrkspc_01AbCdEfGhJkLmNpQrStUvWx"
}
```

The principal is the identity that the key acts as, here a user identified by `user_id`. The `scope` object has the type `"workspace"` and names the Workspace in `workspace_id`. These shapes come from an example of a `"user"` key, so Noor's script checks each object's `type` before reading the ID.